"Agent triggers too often" is the plugin-dev agent triggering guide's entry for a Claude Code plugin agent that gets dispatched more than it should. It asks the author to check two things: whether the trigger scenarios are too generic or overlap with other agents, and whether the frontmatter `description:` fails to say when NOT to use the agent. The recommended fix is to narrow the scenarios and, if needed, add a "Do not invoke when..." line to `description:`.